**Which RBAC Roles administrators can change or delete**

Whether an organization's administrators may change or delete an RBAC (role-based access control) Role depends on its kind. Roles that Anthropic provisions are closed to both actions, while custom roles allow administrators to do both. The documentation of the Anthropic Terraform provider (public beta) states this distinction for its `anthropic_beta_rbac_roles` data source, where the Anthropic-provisioned kind appears as `built_in` and the administrator-editable kind appears as `custom`, each nested under an item's `source` attribute.